A product strategist has to write a report on a market that her company might enter. The work needs public information from the web as well as internal material, and it involves several rounds of digging. She first tried the "Ask Your Org" project, Claude's enterprise search on Team and Enterprise plans, which is tuned for quick retrieval from connected internal sources.

Claude's Research feature fits this job better. Research is designed for deep, multi-step investigation of a specific topic, and it automatically carries out extensive searches of both the web and internal data. That makes it the choice for complex research projects like hers. She should plan for two costs: Research takes longer than enterprise search, and it may use more messages. For a quick lookup of a single internal fact, enterprise search remains the faster option.